A plugin made with **Create with Claude** in claude.ai or the Claude desktop app is stored on your account for the organization you created it in. For that reason, it is available in three places: your chats, Cowork, and Claude Code. In Claude Code it appears as a synced plugin. The plugin itself is a package of skills, commands, and connectors.